Developers began handing off hours of work at a time in 2025, by Anthropic's account, once an agent was available at the command line. The product that put it there was Claude Code. A year earlier, in 2024, workplace AI had meant a chat window. Anthropic uses this shift to show how quickly AI at work has changed in its guide to deploying Claude Cowork.